**Go SDK. Need the full set of values `Status` can hold on a Claude Managed Agents dream, one line each.**

There are five. A dream (research preview) is an asynchronous job that turns a memory store and past sessions into a new, reorganized store. The field is `Status` in Go and C#, and `status` elsewhere.

- `pending`: creation succeeded and the dream is queued.
- `running`: the pipeline is processing.
- `completed`: it finished successfully, and the new memory store is in `outputs` (`Outputs` in Go).
- `failed`: the run ended with an error.
- `canceled`: the run was canceled.

The last three are terminal states, so polling can stop on any of them.